**When can a throttled Managed Agents request be retried?**

The rate limit headers answer that question, so a client reads them to time its next attempt. Consider a batch script that creates sessions in a tight loop through Claude Managed Agents (beta) and sends more requests than allowed. The response it gets has HTTP status 429, and the JSON error body identifies the condition in `error.type` as `rate_limit_error`.